# Decision guide: finding the right self-hosted sandbox code

The self-hosted sandbox examples for Claude Managed Agents, Anthropic's hosted runtime for stateful, tool-using agents, left anthropics/claude-cookbooks for anthropics/claude-quickstarts. Which repository and directory to open depends on what is being looked for.

**A Cloudflare example.** Open the quickstart under `managed-agents/self-hosted-sandboxes` and use the new names. What was `cf/` is now `cloudflare-containers/`, and what was `cf-worker/` is now `cloudflare-worker/`.

**A Daytona, Modal or Vercel example.** These are in the quickstart under the names they always had: `daytona/`, `modal/` and `vercel/`.

**`docker-memory/` or `archil/`.** Both directories were added by the quickstart, so claude-quickstarts is the place to look.

**A general-purpose Docker image.** The quickstart's `docker/` directory is the general-purpose version, and it leaves out `pymongo`.

**The Docker image for the MongoDB Atlas cookbook.** Stay in claude-cookbooks. The old `docker/` image bundled `pymongo` for that cookbook, and it did not go to the quickstarts repository. It now sits in `mongodb_on_cma/self_hosted_sandbox/`, alongside the rest of the notebook's support code. The notebook itself is `CMA_with_mongodb_atlas.ipynb`.

**The code exactly as it last stood in the cookbooks repository.** Browse claude-cookbooks at commit `a4b0d89` and open `managed_agents/self_hosted_sandboxes`. That commit holds the last version of the self-hosted sandbox code that lived there.